A design system for Claude Design, Anthropic's product for building visuals with Claude, can be created in either of two places. One is Claude Code, which Anthropic says works best for organizations that have existing React design systems. The other is any conversation with Claude, which works best for brand design systems with fonts, colors, and brand guidelines.